**Question:** Does the claude.com founder guide really say that non-coders are shipping real products?

**Answer:** Yes, that is one of its opening claims. "The Founder's Playbook: Building an AI-Native Startup" says, "Founders who've never written a line of code are shipping production applications today." It pairs this with a claim about team size: the "lean 10-person unicorn" has gone "from scrappy underdog story to deliberate plan of action." A unicorn is a startup valued at a billion dollars or more. Both statements are the guide's own assertions, and they follow its premise that AI is reshaping how startups are built. The playbook then remaps the Idea, MVP, Launch, and Scale stages according to these new realities.